A team maintaining a subtitle-editing product keeps restoring files from backup whenever an automated edit goes wrong, and a reviewer doubts that an extra checking step would help. Their automation is an Agent Skill, meaning instructions in `SKILL.md` plus scripts that Claude runs. The step under discussion is plan-validate-execute: Claude writes a structured plan file, a script validates it, and the plan is carried out afterward.

Four properties make the pattern effective. Validation happens before changes are applied, so problems surface early. The check is done by a script, which provides objective, machine-based verification. Planning is reversible, since Claude can revise the plan repeatedly while the original subtitle files stay untouched. Debugging is also clearer, because the validator's error messages point to specific problems. For this team, a faulty edit can be corrected while it exists only in the plan file.